Andre, a data engineer, has used a personal Claude account for a year, and his new employer has invited him to its Claude Team organization. He plans to download his history and paste the important chats into the company workspace one at a time.

He may not need to. Someone joining a Claude Team or Enterprise organization can bring much of their work directly into the organization's workspace, with no data export involved.

Two limits apply. The move is possible only if Andre uses the same email address for his personal account and for the organization, so an invitation under a different address wouldn't qualify. Also, not everything moves. The help article "Move your personal Claude account to a Team or Enterprise organization" has the details.